How can Claude know that it can build a spreadsheet before reading how to build one? A developer of a marathon-training planner asks this because his own workaround pastes complete formatting guides for several file types into the prompt up front.

Agent Skills in the Claude API use progressive disclosure, meaning that a Skill's content is loaded in levels. The first level is discovery. At startup Claude loads each Skill's metadata, its name and description, and from that determines which Skills are available. The full instructions are not loaded at this point.

They arrive at the second level. For example, when a `claude-opus-5-6` request lists `pptx` in `container.skills`, includes the required code execution tool and asks for a presentation, Claude determines that the PowerPoint Skill is relevant and loads its full instructions then. For his training spreadsheets, the Skill to list is `xlsx`.